**Importing local Claude Science work: the setting's change record**

Claude Science members may have projects, sessions, and artifacts on their computer that were saved earlier under different sign-ins. An organization setting lets them access that work and add it to their account in the organization. When this setting changes, the Claude API's `GET /v1/compliance/activities` response includes a `ClaudeOrganizationSettingsUpdated` activity whose `updates` entry shows the before and after values, each a boolean that may be null or omitted. That entry has the `type` `claude_science_local_work_import_enabled`.